**Paying less for running summaries**

Marcus keeps the budget for a small language-learning startup. His engineer proposes that their chat app, built on the Claude API, keep refreshing a summary of each conversation behind the scenes so long lessons never stall. Marcus worries that all those extra calls will run up the bill.

The Claude Cookbook recipe "Session memory compaction" (January 2026) answers this by applying prompt caching to the background memory updates, the calls that keep the conversation summary current. According to the recipe, caching reduces the cost of those updates by about 80%. That figure describes the background updates, and it is approximate.

In the recipe's Python code, caching is requested by marking the last user message's text block:

```python
content_block["cache_control"] = {"type": "ephemeral"}
```

Caching works only when the message prefix structure is identical between requests.